A podcast platform's Rust backend sends long transcripts to Claude and estimates their size by dividing the character count by a guessed number. The developer wants a real figure for the request she has already assembled.

Token counting in the Claude API Rust SDK (the `anthropic` crate, in beta) is the `count_tokens` method on `client.messages()`. It takes a `MessageCountTokensParams`, which can be built from existing message params with `from`, so the request doesn't have to be written twice:

```rust
let params = MessageCreateParams::new(
    "claude-opus-5-6",
    [MessageParam::user("Summarize this episode: ...")],
    16000, // max_tokens
);
let count = client
    .messages()
    .count_tokens(MessageCountTokensParams::from(&params))
    .await?;
```

Since `from(&params)` takes a reference, the same `params` remains available afterwards for `client.messages().create(&params)`.